A researcher batch-processes lab notes with the Python Claude Agent SDK and records cost only when a run succeeds. His tally ignores every run that stopped halfway, even though those runs used tokens until the moment they failed.

Error result messages carry `usage` and `total_cost_usd` just as success results do, so he should read cost from results with an error `subtype` too. Python types both fields as optional, which calls for a `None` check:

```python
from claude_agent_sdk import query, ResultMessage
import asyncio


async def main():
    try:
        async for message in query(prompt="Summarize this project"):
            if isinstance(message, ResultMessage):
                if message.usage is not None and message.total_cost_usd is not None:
                    print(message.usage, message.total_cost_usd)
    except Exception as error:
        print(f"Call failed: {error}")


asyncio.run(main())
```

A single-shot `query()` raises after yielding an error result, hence the `try`. Some error results under-report `usage`, and the dollar figure is only an estimate.